**An old script still holds an Enterprise Admin API key from when we set up Claude Enterprise. It's dead by now, right, especially with the IP allowlist on?**

Don't count on that. Enterprise Admin API keys in a Claude Enterprise organization have no expiration, so age alone won't disable one. The IP allowlist (in beta) adds no time limit either: it restricts the addresses a key can be used from, never the period in which it works. Scope matters as well. The Enterprise allowlist applies to the Admin API and the Compliance API when the key covers only your organization, so check that condition before assuming the script's calls are filtered by IP.